# Three ways the Claude SDKs pass fallback state

Seven Claude SDK languages ship a beta middleware that retries a refused message (`stop_reason: "refusal"`) on fallback models. Each one pairs the middleware with a state object named `BetaFallbackState`, and the languages pass that object in three styles.

**A scoped block.** Python and C# wrap the call. In Python, the middleware is `BetaRefusalFallbackMiddleware`, the state comes from `BetaFallbackState()`, and the call runs inside `with state:`. In C#, the middleware is `BetaRefusalFallbackHandler`, the state comes from `BetaFallbackState.Create()`, and the call runs inside `using (state.Use())`.

**A named request option.** TypeScript, Ruby and PHP put the state under a key. TypeScript's `betaRefusalFallbackMiddleware()` takes `new BetaFallbackState()` through the `fallbackState` request option. Ruby's `Anthropic::BetaRefusalFallbackMiddleware` takes `Anthropic::BetaFallbackState.new` through `request_options: {fallback_state: state}`. PHP's `RefusalFallbackMiddleware`, whose name has no `Beta` prefix, accepts `new BetaFallbackState()` either through the `fallbackState` request option or through the constructor's `state`.

**A function or builder call.** Go's `betafallback.BetaRefusalFallbackMiddleware()` uses a state written as `&betafallback.BetaFallbackState{}` and passed with `betafallback.WithBetaFallbackState(state)`. Java calls the middleware `BetaRefusalFallbackInterceptor`, creates the state with `BetaFallbackState.create()`, and passes it with `RequestOptions.builder().fallbackState(state)`.

Some clients fit none of these styles. Neither the Rust SDK nor the `ant` CLI includes the middleware. The middleware also acts only on calls through the beta namespace, which the PHP clients for Amazon Bedrock (`bedrock-mantle`) and Microsoft Foundry lack, so a developer on either of those clients writes the refusal retry by hand.